**Q: How does Claude check that its redlines landed, per the resume-generator demo's docx skill?**

The last step of the redlining (tracked changes) workflow in the docx skill of the resume-generator demo, in anthropics/claude-agent-sdk-demos, is a comprehensive check of the complete document. Claude converts the packed file to markdown and searches the output:

```bash
pandoc --track-changes=all reviewed-document.docx -o verification.md
grep "original phrase" verification.md  # Should NOT find it
grep "replacement phrase" verification.md  # Should find it
```

According to the skill, the original phrase should not be found and the replacement phrase should be, which verifies that all changes were applied correctly. Claude also checks that no unintended changes were introduced.